**Q: Python SDK, Claude Managed Agents (beta). Which calls and checks go into merging past events with live ones?**

Call `events.stream` before `events.list`, and track event IDs in a set:

```python
def connect_with_consolidation(client, session_id):
    stream = client.beta.sessions.events.stream(session_id=session_id)
    history = client.beta.sessions.events.list(
        session_id=session_id,
    )
    seen = set()
    for ev in history:
        if not ev.processed_at:
            continue
        seen.add(ev.id)
        yield ev
    for ev in stream:
        if ev.id not in seen:
            seen.add(ev.id)
            yield ev
```

The history loop skips any event without `processed_at`. Such an event is still queued, and the stream sends it once it has been processed, so it must stay out of `seen`. Every other history event is recorded and yielded. The stream loop then yields only IDs that aren't in `seen` yet.